**Q: Can I paste my private key's base64 text into the terminal when storing a secret for Claude Code's self-hosted Agent Proxy? Or give it to Claude in chat to save?**

Do neither. Enter each secret value yourself, and keep it off command lines and out of chat.

Pasting is also unreliable for long values, because a terminal cuts a typed or pasted line. The cut comes at 4,095 characters on Linux and at 1,024 characters on macOS. Pass any value longer than a short token, such as a private key's base64 text, from a file or from a pipe on standard input. Afterward, check the stored value as the proxy's account by its size rather than by printing it.